A procurement lead at a mid-sized manufacturer is not a lawyer, but she handles supplier contracts daily. Looking through contract plugins for Claude, she asks whether such a tool is meant only for attorneys or whether her team counts as an intended user.

The LinkSquares listing on the Claude marketplace answers this directly. It describes the plugin as "Purpose-built for legal and business teams," so a procurement group is within the audience it names. The listing also claims that LinkSquares helps those teams "move work forward faster with trusted contract data and AI-powered workflows, directly within Claude." The speed and trust in that sentence are the listing's own description of the product. The plugin's stated functions are creating agreements, managing legal requests, and searching contract data.